**Decision guide: which Claude Platform control fits the need**

Several Claude Platform settings influence how many tokens Claude uses. Each entry below starts from a developer's goal.

**"I want Claude to pace itself over a long agentic task."**
Look at task budgets. They give Claude a token budget for the entire agentic loop. The budget is advisory and is meant to help the model self-regulate.

**"I want each response to be more thorough, or cheaper."**
Use the effort parameter, which sets how much work goes into a response. In the Messages API it is `output_config.effort`.

**"I want later turns of a conversation at a different effort level."**
Two routes exist. A per-message effort change, on a model that supports it, leaves the prompt cache intact. Sending a new top-level `output_config.effort` with the next request also changes the level, but it can invalidate some or all of the prompt cache, which holds prefixes from earlier turns.

**"I want to control reasoning depth on Claude Opus 4.5."**
Use two settings together. No other extended-thinking-only model supports effort. Pick the effort level for the task first, then set `budget_tokens`, the token budget for thinking, to match the reasoning depth needed.

**"I want Claude to think more on a model in adaptive thinking mode."**
Raise effort. In adaptive mode, where Claude decides when and how much to think, the effort level affects both the frequency and the depth of thinking.